**Claude Sonnet with an unfilled required parameter**

Claude Sonnet models, such as Claude Sonnet 5.6, can go either way when a prompt doesn't supply a required tool parameter in the Claude API. One possibility is that the model infers a reasonable value and issues the tool call, for instance choosing a city for a `get_weather` tool's `location`. The other is that it asks the user, especially when it is prompted to think before outputting a tool request. Neither outcome is guaranteed.